"No audio after joining" is an issue in the Zoom plugin's "Common Issues" guide for the Zoom Video SDK on Windows, and its stated cause is that audio isn't connected. The fix has two parts. The app connects audio by calling `startAudio()` in the `onSessionJoin` callback, and it also ensures that `audioOption.connect` is `false` during the join.

```cpp
context.audioOption.connect = false;  // Connect in callback
```

```cpp
void onSessionJoin() override {
    sdk->getAudioHelper()->startAudio();
}
```